Every Monday, Rosa, a restaurant manager, pastes the same note into Claude: her supplier list and the fact that she writes staff schedules in Spanish. She would like Claude to hold that information instead.

Claude's memory accepts specific additions directly. In the new memory experience, Rosa goes to Settings > Your Claude and selects "Open" next to Claude's memory. In the older Settings layout, she goes to Settings > Memory. There she uses the "Tell Claude what to change" box to enter the information she wants added. She can also skip the settings and ask Claude in chat to add it to memory.

The same two routes help after a memory import from another AI provider, when something was left out. Claude's memory is designed to focus on work-related topics, and imported personal details unrelated to work may not be retained.